Ingrid manages a small agency whose developers use a mix of laptops and subscriptions. One of them showed her a bar chart drawn inside a terminal, and she wants to work out who else on her staff can get the same thing.

The charts come from easel, a mod built into Claude Code, and Anthropic's changelog entry of November 20, 2026 gives three conditions for them. The version is Claude Code 2.1.330. The plan is Pro or Max, or a Team or Enterprise plan that is eligible. The operating system is macOS or Linux. Ingrid can check each developer against that list: a Max subscriber running 2.1.330 on macOS meets all three, while someone on a Team plan has easel only if that plan is among the eligible ones.